**Naming a Claude Code session**

*Question:* I juggle several Claude Code sessions and can't tell them apart. Can I label them? I'm also terrible at thinking up names.

*Answer:* Use `/rename [name]`. It renames the current session and displays the name on the prompt bar:

```
/rename auth-refactor
```

If nothing comes to mind, run `/rename` with no name, and Claude Code generates one automatically from the conversation history. The command is also available in non-interactive mode (`-p`), so it isn't limited to interactive sessions. Names are capped at 200 characters. Later, `/resume` can resume a conversation by its ID or by its name.